A pet-adoption site writes animal bios with Claude on Amazon Bedrock from a TypeScript function. The developer set the region while running `aws configure`, and requests still go to `us-east-1`.

This is how the TypeScript `AnthropicBedrock` client, the default export of `@anthropic-ai/bedrock-sdk`, picks a region. It never reads `~/.aws/config` for one. When `awsRegion` is omitted it looks at `AWS_REGION`, and when that variable is missing it defaults to `us-east-1`. Set the variable or pass the option:

```typescript
import AnthropicBedrock from "@anthropic-ai/bedrock-sdk";

const client = new AnthropicBedrock({
  awsAccessKey: "<access key>",
  awsSecretKey: "<secret key>",
  awsSessionToken: "<session_token>",
  awsRegion: "us-west-2"
});
```

`awsAccessKey` and `awsSecretKey` carry the AWS keys, and `awsSessionToken` is for temporary credentials. For models numbered 4.6 or lower, install `@anthropic-ai/bedrock-sdk@0`, since they don't support the latest SDK's default API version, `2026-10-21`, on Bedrock.